**The print shop's header experiment**

A print shop has an agent that opens customer artwork in a layout program and exports it for the press. Its requests began failing with a 400 after a model change, so the developer double-checked that the beta header for his tool version was attached. It was, and the error remained.

On the Claude API, a beta header cannot make a model accept a computer use tool version that it doesn't take. Claude Opus 5.5, for example, rejects `computer_20251124` on the Claude API with or without that version's header. The version itself has to change, in one of two ways:

- On a model that supports the computer use toolset, send `computer_toolset_20260801` and make the other changes for migrating from `computer_20251124`.
- Otherwise, send the earlier tool version listed for that model and platform, if there is one.